An IT coordinator at a small architecture firm keeps an inventory of every add-on the staff use, recording its parts and any outside address it talks to. A colleague has asked to use Pagespool's Sankey Diagram Maker plugin with Claude to chart project spending, so the coordinator needs those details for a new entry.

The "What's included" part of the plugin's Claude marketplace listing names two components. The first is Pagespool for D3, and the listing says it connects to api.pagespool.com, which is the address to record. The second is sankey-diagram-maker, described as for use when someone wants to see where something comes from and where it goes. The inventory entry for Sankey Diagram Maker thus has two parts, Pagespool for D3 and sankey-diagram-maker, with one listed connection, api.pagespool.com.